Aiko maintains an MCP client library, and a user reports that following forty chat channels at once opens forty network connections. This follows from how push mode works in the MCP Events extension (SEP-3415, created 2026-10-05), as laid out in its non-normative client SDK guidance.

Push delivery uses `events/stream`, a long-lived request that delivers events as notifications. The SDK opens one `events/stream` per subscription and routes incoming notifications by `_meta["io.modelcontextprotocol/subscriptionId"]`. Adding a subscription opens a new stream, and removing a subscription cancels its stream. On HTTP/1.1 every stream is its own TCP connection, which explains the forty connections. The guidance says SDKs SHOULD prefer HTTP/2 when many subscriptions are active, so that is the change Aiko should make in her library.